**The Kotlin join function in the Zoom plugin's Android Video SDK example has no permission code in it. I take it my app still has to deal with camera and microphone access itself, including a user saying no?**

Yes. The `joinVideoSession` function in the Zoom plugin's Video SDK skill (partner-built, in anthropics/knowledge-work-plugins) covers the token, initialization, listener, join, and media start steps, and it shows no permission requests. The notes that accompany it advise: "Keep camera/mic permissions and denial handling explicit." That advice has two parts. The app should deal openly with camera and microphone permissions, and it should also have explicit handling for the case where permission is denied. The example ends by calling `videoHelper.startVideo()` and `audioHelper.startAudio()`, the steps that start the local video and audio those permissions concern.